The Scalable Capital plugin listing in the Claude marketplace carries a set of warnings for anyone connecting a Scalable account to Claude. It states that "AI makes mistakes." It also says that Scalable Capital does not review or monitor Claude and does not provide investment advice, and that Claude's responses and actions are subject exclusively to the terms of Anthropic. The notice ends with the sentence "You bear the risks of investing."